**Letting an organization rule set aside a repository's rules for a file**

An organization may want its own Claude Approvals rule to decide a file's approval requirement regardless of what the repository's policy says. One setting does that: the repository's rules for the file are skipped, including stricter ones and ones that carry `nested: inherit`, and so are the organization's own `overwrite` rules. It works only where the organization's rule has a `verdict` and applies to the file. The setting is `nested: bypass`, written on the rule in the organization policy.